The `build-zoom-meeting-sdk-app` skill in the Zoom plugin of anthropics/knowledge-work-plugins sends readers to three companion resources. The `zoom-oauth` skill covers authentication flows for OAuth and signatures. The `probe-sdk` skill handles pre-join diagnostics on the web and is meant to run before Meeting SDK init/join, so that low-readiness devices and networks can be gated. Its 5-Minute Runbook, `RUNBOOK.md`, is recommended before deep debugging.